Suppose a Model Context Protocol (MCP) client gets this error object back from a server:

```json
{"code": -32601, "message": "Prompts not supported", "data": {"reason": "Server does not support the prompts capability"}}
```

In MCP specification version 2026-07-28, this is an example of what a server sends when the client has called `prompts/list` although the server never advertised the `prompts` capability. The method is unavailable on that server, and code -32601 identifies the error as `MethodNotFoundError`.